`anthropic_access` is the event type that signals a person at Anthropic viewed your data. Access Transparency delivers it through the Compliance API Activity Feed on Claude Platform and on Claude Platform on AWS. To learn why the view happened, look up the event's reason in the reason codes, which describe the types of reasons Anthropic would access content. To verify the events themselves, use the transparency log.